Client-side direct execution asks for minimal re-architecting and leaves the environment and instructions fully in the developer's hands. It implements programmatic tool calling, meaning Claude invokes tools from code, by having the application run that code locally. The risks are serious: the code is untrusted and has no sandbox around it, and tool calls can serve as vectors for code injection. Adopt it when the application can safely run arbitrary code, the smallest implementation is the aim, and Anthropic's managed offering on the Claude API doesn't fit.